**Reading a `thinking_mismatch_allowed` entry**

`thinking_mismatch_allowed` identifies a `thinking` block that failed the Claude API's preserved-thinking check (the match between a block's signature and the system prompt, tools and messages before it) on a request that nevertheless got no error. Each failed block produces its own entry. The entries show up when the request carries the beta header `thinking-binding-controls-2026-08-01` alone, meaning the `prefix_mismatch_behavior` field is not set. Three entries in one response therefore point to three blocks that failed the check.